Oleg's data-migration agent runs for hours on Claude Fable 5.2. When the history grows long, his own code pauses, writes a summary, and swaps it in for the old messages. The Messages API now rejects those requests.

Swapping out old messages modifies the context before a thinking block, the encrypted record of Claude's reasoning. Preserved thinking returns an error for that, and it applies to all API accounts on Claude Fable 5.2. Client-side compaction like Oleg's is likely the most common reason integrations need to change.

Compaction, a beta feature, replaces it. It can summarize older turns while keeping the most recent turns word for word, and it can build the summary in the background while the agent keeps working. If Oleg runs on Amazon Bedrock, Google Cloud Vertex AI, or Microsoft Foundry, he should check the Compaction documentation for availability there.